Memory stores in a Claude Managed Agents self-hosted sandbox are downloaded into folders under `/mnt/memory`, so the account that runs the SDK worker must be able to make directories there. This command grants that, with your worker's account in place of `<worker-user>`:

```bash
mkdir -p /mnt/memory && chown <worker-user> /mnt/memory
```

Without the permission, the mount fails, and the worker logs `cannot create the memory store's folder` along with `the worker host must make this mount path writable`.